**Q: How long do Safety Case files live in my S3 bucket, and can I make it 30 years?**

Thirty years is out of range. For customer-owned storage on Amazon S3 in Enterprise Frontier Safeguards (beta), expiry is controlled by `ReviewExpiryDays` in the CloudFormation template, or `review_expiry_days` in Terraform. It's the number of days after which Safety Case files and your team's responses expire. The default is 2,555 days, about 7 years, and the maximum is 9,999 days, which is under 30 years. Summaries are an exception: a summary expires after 28 days if that comes sooner than your number. This is the one value in the setup file that you can set yourself. A new number also applies to files already in the bucket.